You found a key in sandbox code and can't tell whose it is. Provided it isn't a Claude Code routine token (testing one can start a run), use it in a Claude API call made from outside the sandbox. The response names the owner's ID, which you hold against the Organization ID shown under Organization settings in the Claude Console for the organization running the Claude Managed Agents (beta) session. Different values make it another organization's key, except when the owner is one of your trusted organizations. The header to read is `anthropic-organization-id`.